Safety Cases under Enterprise Frontier Safeguards (EFS) travel from Anthropic to the customer. Anthropic runs automated safety monitoring and sends the flagged cases that it finds. Reviewing them is the organization's job and has three parts: receiving the cases, investigating them and responding to them. EFS, a beta Zero Data Retention offering for eligible organizations that use Claude's most capable models, always has Anthropic Human Review off, so the reviewers are people at the organization and not reviewers at Anthropic.